Every environment is listed, yet a coworker's skills, vaults, memory stores, agents, and sessions are missing. In the web console of a self-hosted Claude Managed Agents server, that pattern is expected for someone holding the `user` or `developer` role, who sees only their own creations of those five kinds. Switching to the API doesn't change it, because roles apply there too. Seeing the whole server takes the administrator role.